**Rejoining a tournament bracket agent from a laptop that slept**

An e-sports organiser's laptop sleeps while a Claude Managed Agents session is still building match schedules. The Go client's wake-up routine fetches everything that happened so far and opens a live connection afterwards.

The order should be the other way round. Open the stream first, list past events while the open stream buffers, and start reading live events last:

```go
// 1. Open the stream
stream := client.Beta.Sessions.Events.StreamEvents(ctx, session.ID, anthropic.BetaSessionEventStreamParams{})
defer stream.Close()

// 2. List history while the stream buffers
history := client.Beta.Sessions.Events.ListAutoPaging(ctx, session.ID, anthropic.BetaSessionEventListParams{})
for history.Next() {
    // record history.Current().ID
}

// 3. Tail live events
for stream.Next() {
    // skip recorded IDs, handle the rest
}
```

Events arriving during step 2 wait in the stream's buffer. The recorded IDs let step 3 skip anything already listed. Check `history.Err()` and `stream.Err()` after their loops, and answer any unanswered `ask` found in the history.